**A launch-day rate that no longer reconciles**

An engineer on a language-tutoring app checks Anthropic's September 24, 2026, benchmark costs for Claude Sonnet 5.5 against a pricing config that she wrote when the model launched. Her cached-token line looks twice as expensive as it should.

A cache read is a prompt token served from the prompt cache. For Claude Sonnet 5.5 it cost $0.20 USD per million tokens at launch, and it currently costs $0.10 USD per million. Anthropic priced the September 24 runs at the current rate, applied to the token counts recorded for each run.

Her config needs $0.10 for that model. At that rate, 40 million cache-read tokens come to $4 USD, where the launch rate gave $8 USD. Cache-read prices differ by model, so the $0.10 entry belongs to Claude Sonnet 5.5 and should not be copied to other rows.